About $5 a month, a URL that stays stable, a deploy that takes minutes, a restart button in the dashboard and a Tokyo region are the reasons the Agent Battle event server README (anthropics/cwc-workshops) gives for its recommended host. Getting there takes four steps: `fly launch --copy-config --no-deploy`, then `fly volumes create event_data --size 1 --region nrt`, then `fly secrets set` for the environment variables, with both keys generated by `openssl rand -hex 16`, and finally `fly deploy`. The host is Fly.io, listed as hosting option A.